No extra step is required to trigger a Skill once it is attached to a Claude Messages API request with code execution enabled. On supported models such as `claude-opus-5-6`, Claude decides for itself, based on relevance to the request. It starts from the metadata placed in the system prompt, namely every listed Skill's name and description, and fetches complete instructions only at the point of need. For Agent Skills, which are folders of instructions, scripts and resources, these stages are called metadata discovery and automatic use.